At a company that hosts online workshops, Leila is building a side panel that shows the text messages of a session. It has to add new messages, drop deleted ones and notice when chat privileges change. The Zoom Video SDK for Linux reports these through three chat callbacks of its C++ event interface, `IZoomVideoSDKDelegate`. From the API reference in the partner-built Zoom plugin (anthropics/knowledge-work-plugins):

```cpp
virtual void onChatNewMessageNotify(IZoomVideoSDKChatHelper* pChatHelper,
                                   IZoomVideoSDKChatMessage* messageItem) = 0;
virtual void onChatMsgDeleteNotification(IZoomVideoSDKChatHelper* pChatHelper,
                                        const zchar_t* msgID,
                                        ZoomVideoSDKChatMessageDeleteType deleteBy) = 0;
virtual void onChatPrivilegeChanged(IZoomVideoSDKChatHelper* pChatHelper,
                                   ZoomVideoSDKChatPrivilegeType privilege) = 0;
```

The first argument is always `IZoomVideoSDKChatHelper*`, the chat messaging helper. A new message comes as an `IZoomVideoSDKChatMessage*`. A deletion passes no message object, only the string `msgID` and a `deleteBy` value, so Leila's removal code works from the ID. A privilege change adds a `ZoomVideoSDKChatPrivilegeType`.